A saved environment variable may be missing when a Code session starts in Claude Desktop. Variables able to alter the way Claude Code loads have been left out of starting sessions since v6.28899.2, which came out on 2026-11-19. To learn which saved variables are affected and where they should go instead, the place to look is the environment editor.